**Sending both traceparent and baggage from the Anthropic TypeScript SDK**

*We want our Claude API requests from TypeScript to carry the OpenTelemetry `baggage` header as well as `traceparent`. How do I configure the two together?*

Combine two propagators in a `CompositePropagator` and register the result globally. A propagator writes OpenTelemetry context into request headers, and the Anthropic TypeScript SDK uses the globally registered one. List `W3CTraceContextPropagator` and `W3CBaggagePropagator` in the `propagators` array:

```typescript
import { propagation } from "@opentelemetry/api";
import {
  CompositePropagator,
  W3CBaggagePropagator,
  W3CTraceContextPropagator,
} from "@opentelemetry/core";

propagation.setGlobalPropagator(
  new CompositePropagator({
    propagators: [new W3CTraceContextPropagator(), new W3CBaggagePropagator()],
  }),
);
```

The imports are split across two packages. The three propagator classes live in `@opentelemetry/core`, while `propagation` comes from `@opentelemetry/api`. With this registered, the SDK sends both headers.